Interviewers need a way to share what they found and to reach a decision. Anthropic's human-resources plugin, in the GitHub repository anthropics/knowledge-work-plugins, gives them a structured format for both purposes. The format is called the debrief template, and the interview-prep skill specifies it alongside role competencies, a question bank and a scorecard.